Nothing looks broken on Darius's laptop. His Claude Code plugins run and no error appears, yet a coworker has commands he has never seen. Both use the same private marketplace over HTTPS with automatic refresh enabled. The difference is that Darius's git setup asks for his password each time.

That explains the symptom. Background auto-update, Claude Code's unattended refresh of marketplaces and plugins after a session starts, never prompts. A git credential helper that needs to prompt can't answer in the background, so the update fails quietly. The existing checkout, his local clone of the marketplace, stays in place, and his plugins keep working from the last synced state. To receive updates, Darius signs in to his credential helper so it stores a credential for the host. On GitHub, that means `gh auth login` followed by `gh auth setup-git`.